# Is "Claude with Amazon Bedrock" the right course for you?

"Claude with Amazon Bedrock" is a Claude Academy course that takes 8 hours. Its subject is integrating and deploying Claude through Amazon Bedrock, and it spans API implementation, tool use, RAG (retrieval augmented generation) pipelines, agents, and production-ready applications on AWS. Three questions settle whether it fits.

**Are you building an application?** The intended audience is developers who want to add AI features to their apps. Someone who writes software and plans to put Claude inside it matches that description.

**Will you reach Claude through AWS?** The course works with Claude models through the AWS Bedrock API. It begins with basic requests and progresses to advanced agent implementations. Along the way you learn to make API calls, implement tool use, build RAG pipelines, work with MCP (Model Context Protocol) servers, and use Claude Code and computer use for automation. A team whose product will call Claude on Bedrock gets material written for that platform.

**Do you meet the prerequisites?** There are three:

| Prerequisite | What to check |
|---|---|
| Python | You are proficient in Python programming. |
| JSON | You have basic knowledge of handling JSON data. |
| AWS | You have an AWS account with Bedrock access. |

The levels differ. Python is expected at the level of proficiency, while basic knowledge is enough for JSON. The account requirement has two parts, since an AWS account alone does not satisfy it unless that account also has Bedrock access.

If all three answers are yes, set aside 8 hours and begin with the course introduction. If only the third answer is no, close the gap in Python, JSON, or account access before you start.